**I heard the OpenAI Ads by Markifact plugin changes budgets and bids on its own once it is connected. True?**

That is mistaken, going by the plugin's Claude marketplace listing, which states: "Every change waits for your approval." The plugin can handle budgets and bids, but an edit to either one waits until you approve it.

The listing says the work is done by Markifact's OpenAI Ads (ChatGPT ads) MCP. That MCP builds campaigns, ad groups and ads. It manages budgets, bids, audiences, pixels and product feeds, and it pulls performance reports. The approval step is described as covering every change, so it applies to a new campaign or an audience edit just as it does to a bid.